Someone building a customer-support bot in Rust sends the model's previous answer back with each new turn. She wonders whether the library quietly trims or fixes that answer along the way, and whether it keeps copies in memory without telling her.

The CLAUDE.md of anthropics/anthropic-sdk-rust, Anthropic's Rust SDK for the Claude API, rules both out for its hand-written helpers. A helper does not clean up, guess or repair, unless its docs say so. A reply, which is the model's message, goes back into a request as it came, and one that does not fit its type is an error.

Costs are handled just as explicitly. A cost is asked for at the call, as with `accumulate()`, and whatever clones or buffers says so in its docs. She can check an item's docs for both kinds of behavior.